`client.messages.stream()` is the method for streaming text responses from Claude, according to the evaluation set of the Claude Cookbook's retrieval augmented generation guide (July 2, 2024), a guide that uses the Python `anthropic` library. After calling the method, the code iterates over the `stream.text_stream` attribute to read the text:

```python
for text in stream.text_stream:
    print(text)
```